**Setting `Authorization` or `Host` headers from Claude Code settings**

A project or managed settings source that sets a header such as `Host` or `Authorization` needed approval starting with Claude Code 2.1.251 (August 28, 2026). The requirement covered routing headers, credential headers, API-behavior headers, and headers that identify an org or tenant. The variable that carries these headers, and that the change applied to, is `ANTHROPIC_CUSTOM_HEADERS`.